Claude Opus 5 and Claude Sonnet 5 code meets the same three changes on Claude Opus 5.6, among others: thinking can't be disabled, a tool call can't be forced, and the default effort is lower. Price is where the two starting models part. Claude Opus 5.6 is cheaper per token than Claude Opus 5, whereas its input and output prices are both above those of Claude Sonnet 5. These points apply to Messages API code.